**Q: My research agent works on a project over several days, and each new session starts from zero. Is there a built-in tool for this, and is there a catch?**

The Claude API's memory tool addresses this. It lets Claude save context across sessions by reading from and writing to a `/memories` directory, so notes written in Monday's session can be read back on Tuesday.

The catch is storage. Memory is a client-side tool: Anthropic defines it, but your harness executes it. You have to implement the storage backend that sits behind `/memories`. Budget time for that piece, because declaring the tool does not give you Anthropic-run storage.